**What's the right way to work out what Claude Code subagents cost us? I was going to add up the `subagent_completed` events.**

Adding those up gives the wrong figure, since `total_tokens` on `claude_code.subagent_completed` reflects only each subagent's final request. Claude Code's OpenTelemetry metrics are the proper source: take the token counter for tokens and the cost counter for cost, and filter both to `query_source` `"subagent"`.

One caveat applies to that filter. The `"subagent"` category also includes requests made by agent-based hooks, and those hooks emit no subagent event. If you use agent-based hooks, part of the filtered usage will have no matching `subagent_completed` event. The event itself remains suited to rolling up tool use and run time by subagent type.